**Q: Someone told me that moving a production agent to a newer model doesn't have to be a big undertaking if you have good evals. True?**

That matches the view of Anthropic's forward deployed engineering (FDE) team. With the agent's eval suite in place, it says, the team "can treat a model upgrade as a routine change rather than a project." The eval suite is the set of test cases and graders that scores the agent, and the claim depends on having it. The upgrade still gets tested: the FDE playbook has the owners of a live agent run regression evals on every change, model upgrades included.